**Finding out whether the app itself gets through**

A school district's network engineer has been opening web pages in a browser to judge whether a teacher's failing downloads are a network problem. He wants evidence from Claude Desktop on third-party (3P) itself.

The diagnostic report supplies it. On the affected device, he goes to **Help → Troubleshooting → Generate Diagnostic Report**, clicks **Export to file**, saves the `.zip` file, and opens `reachability.txt` inside it. He then finds the line for `downloads.claude.ai`, the host that serves the virtual machine workspace bundle and the Claude CLI binary.

* A line starting with `✗` means that the app's request failed.
* A line starting with `✓` means that the app got an answer of some kind.

A `✓` doesn't show that files arrive complete, because the answer can come from a proxy. With a `✓` and continuing failures, the district's proxy remains a possible cause.